The name Claude Models on Google Cloud (Anthropic managed) refers to one specific arrangement: Anthropic operates the Claude API, and customers get to it through a Google Cloud project of their own. Three things come from the Google side. Callers authenticate with Google credentials, Google Cloud IAM (Identity and Access Management) decides who has access, and charges are billed through Google Cloud Marketplace. The parenthetical matters, because it separates this offering from Claude on Vertex AI, which Google operates.